**Org owner, no seat. Fastest way to give myself one in Claude for Government?**

Open your own profile on the Account tab. When an organization owner with no seat views it, the page links straight to **Admin → Users**, and that is where you assign yourself a seat. The Account tab's details are read-only, so the assignment happens on the admin page that the link opens.

An owner can be missing a seat because Claude for Government grants administrative access and Claude usage separately. Until you have a seat tier, which sets your usage allowance and the models you may use, you cannot send messages to Claude, and the Usage tab shows "No seat tier assigned."